The `daily-ai-visibility-report` skill comes with Atlan's AEO Skills plugin in the Claude marketplace. It rechecks the user's watched pages for three problems: blocked AI crawlers, noindex tags and weak answers. The report then says what changed and names one thing to improve. It is meant for users who ask for a daily AEO (answer engine optimization) or AI visibility report.